`ugc-creator-script` is the skill in UGC Video Ads Skills - Automations.app that plans or drafts conversational scripts for user-generated content (UGC) video ads. According to the plugin's Claude marketplace listing, it works using a supplied product brief, an authentic creator voice, timed beats, evidence and a clear CTA (call to action).